**Environment variables in the Zoom plugin's MCP OAuth setup guide**

The MCP (Model Context Protocol) OAuth setup guide of the Zoom plugin, in Anthropic's knowledge-work-plugins repository, lists five environment variables for the Zoom MCP setup. Two hold the app's client ID and client secret, two hold access tokens, and one holds the refresh token.

```bash
ZOOM_CLIENT_ID=your_client_id
ZOOM_CLIENT_SECRET=your_client_secret
ZOOM_MCP_ACCESS_TOKEN=your_access_token
ZOOM_DOCS_MCP_ACCESS_TOKEN=your_docs_access_token
ZOOM_REFRESH_TOKEN=your_refresh_token
```